# Test plan: optional and nullable fields in Access Transparency events

A parser for `anthropic_access` activities, the Compliance API Activity Feed records that Access Transparency writes when an Anthropic employee views covered content, must tolerate fields that are missing or null. This Python function takes one decoded activity:

```python
def locate(event):
    details = event["resource_details"]
    return {
        "org": (event["organization_id"], event["organization_uuid"]),
        "workspace": (event.get("workspace_id"), event.get("workspace_uuid")),
        "resource": (details["type"], details.get("id"), details.get("parent")),
        "leaf": event.get("transparency_log_leaf_index"),
        "profile": event.get("user_profile_id"),
    }
```

Write a fixture for each of these cases:

| Fixture | Rule it exercises |
| --- | --- |
| No `workspace_uuid` | The UUID is present only when the access was scoped to a workspace. |
| `workspace_id` is null | The field is a string or null. |
| `resource_details.id` is null | The content identifier is a string or null. |
| `parent` null, then omitted | Both forms occur until resources with parents, such as a conversation containing a message, are supported. |
| An unfamiliar `resource_details.type` | The enum is currently only `message` but is extensible. |
| Leaf index of `0` | The integer is a zero-based position in the organization's transparency log (beta), so zero must not be treated as missing. |
| No leaf index | The field is absent when the event has no leaf. |
| No `user_profile_id` | The `uprof_...` ID appears only when the accessed or preserved content was created under a user profile. |

Every fixture should carry `organization_id` in tagged `org_...` form and `organization_uuid` in UUID form. Verification code needs one more check: `workspace_uuid` is not among the log's leaf fields, so an inclusion proof doesn't cover it.